Lena's festival-planning assistant can check weather and news, yet her logs show only the weather lookup running, even when both were requested. Her code finds the first tool request in the reply and stops.

Claude Sonnet 5.5 (`claude-sonnet-5-5`) may call several tools in parallel within one assistant turn of the Claude API. Each call is its own `tool_use` block in `response.content`. In a Claude Cookbook run about a London meetup, Claude Sonnet 5.5 said of weather and news, "Neither depends on the other, so I'll run both now."

Her Python loop has to collect every block:

```python
tool_use_blocks = [block for block in response.content if block.type == "tool_use"]
```

She then runs each one, builds a `tool_result` block for each, gathers them in a `tool_results` list, and returns them in a single user turn:

```python
full_conversation.append({"role": "user", "content": tool_results})
```